The Sent connector, which links Claude to customer messaging on SMS, WhatsApp and RCS, manages contacts. It creates them from phone numbers, with a limit of 10 per call, and it can list, view and delete them. Claude can also check message counts and success rates by channel. The contact tools are `contacts.create_many`, `contacts.list`, `contacts.get`, `contacts.delete` and `contacts.message_summary`.